Knowing its own data gives an organization an edge when it screens what an AI agent sends out, since no one is better placed to develop patterns matching the data it owns and processes. The typical goal at that stage is preventing data loss. Screening what comes in has another aim, shielding the agent from malicious actors, yet its techniques carry over. Anthropic's guide "Zero Trust for AI agents" draws this comparison between output filtering and input sanitization.